Whenever Mei hands Claude Code a long job on her accounting software, she rereads the bottom of the terminal with VoiceOver every minute or so to learn whether it has finished or is stuck waiting for her.

Screen reader mode removes that polling. In this mode, which she starts with `claude --ax-screen-reader`, Claude Code rings the terminal bell when it needs her attention. The bell rings in three cases:

- Claude finishes a reply.
- A prompt or dialog needs her answer, such as a permission prompt.
- A tool that ran longer than 5 seconds finishes.

Mei can turn to other work and come back to the transcript when she hears it. The sound is her terminal's standard alert. If she wants it quiet during a meeting, she silences it by changing the bell setting in her terminal application.